A help desk lead at a shipping company, Tomás, is sorting rollout-week tickets that all say roughly "Claude isn't working." His company deployed Claude Desktop on third-party (3P), which is Claude Desktop with a managed configuration that turns on third-party inference mode. He wants categories that his technicians can match to a known problem.

The troubleshooting guides for Claude Desktop on 3P are organized by symptom and cover six installation or setup failures:

1. The app shows the claude.ai sign-in screen.
2. The app shows a configuration error.
3. The workspace or Claude CLI fails to download.
4. Windows security policy blocks the workspace.
5. Claude keeps crashing after a new version is installed.
6. Endpoint security software blocks chats, tasks, and Code sessions.

Tomás can tag each ticket with one of these and follow the matching guide. Technicians can also generate a diagnostic report for the company's Anthropic representative.